**How many iterations does an outcome get in Claude Managed Agents?**

Three iterations is the limit that applies when an outcome is defined for a Managed Agents session (beta) with no number given. A developer who wants a different limit can state one, up to a ceiling of 20; a figure such as 25 is beyond what is permitted. The setting is `max_iterations`, sent on the `user.define_outcome` event, and this sample raises it to 5:

```json
{"type": "user.define_outcome", "description": "Build a DCF model for Costco in .xlsx", "rubric": {"type": "file", "file_id": "file_01..."}, "max_iterations": 5}
```